**Reading why a remote sandbox check failed**

A site reliability engineer at a streaming service wants to sort remote hosts' sandbox problems by cause before assigning repairs.

When the sandbox check fails in a Claude Desktop SSH remote session, the collector set in `otlpEndpoint` receives `desktop_ssh_sandbox_check_failed`, unless `otlpDesktopLogLevel` is `off`. Its attributes include:

- `reason`: `cannot_start`, `unsupported`, `overridden`, or `unknown`
- `backend_kind`: `ssh`
- `sandbox_on`: `false` when Claude Code reports no sandbox running, `true` when it reports one that Claude Desktop can't match to the policy, and absent when Claude Code doesn't say

Grouping by `reason` gives the breakdown. Two cases send no event: a start refused because `sshHostSandboxUnavailable` is `refuse`, and a sandbox that passes the check and fails later. A missing event is therefore no proof that the sandbox runs.